# How to Check an Infor M3 Connection and Scope a Pull in Claude for Manufacturing

These steps follow the rules that the Claude for Manufacturing plugin lays down in `shared/erp-connectors.md` for plants whose ERP (enterprise resource planning system) is Infor M3.

**1. Look for the tools.** The plugin regards a connector as live only if its tools are present in the session and return when called. M3 tools carry names of the form `M3_<program>_<transaction>`. Look for that prefix: each company's server has its own name, but the `M3_` tool names stay constant.

**2. Run the connection test.** The test call is `MNS150MI_GetUserData_CurrentUser`, which appears as this tool:

```
M3_MNS150MI_GetUserData_CurrentUser
```

It reports four values for the signed-in user, `Company`, `Division`, `Facility` and `Warehouse`, and retrieves no business data.

**3. Pick a call from the permitted table.** The file contains a record-by-record table that pairs each record the plugin reads with its NetSuite record and its M3 call. A skill may make the M3 calls in that table and no others.

**4. Filter before pulling.** M3 divides data by facility and warehouse, while company and division are inherited from the signed-in user. NetSuite works differently, scoping by subsidiary and location. Each M3 pull has to be restricted in two ways: to the facility and warehouses recorded under `### ERP scope` in the plant's profile, and to the date window. An unfiltered search is never allowed.